The expansion tracker template in the international-expansion skill (employment-legal plugin, Anthropic's claude-for-legal repository) is a YAML file that opens with the work-product header, which differs by user role. Its first six top-level fields describe the basic shape of the expansion:

```yaml
country: [Country name]
country_slug: [lowercase-hyphenated]
kickoff_date: [ISO date]
first_hire_target: [ISO date or "TBD"]
headcount_12mo: [N]
roles: [list]
```

The slug is lowercase and hyphenated, and the first hire target accepts "TBD" in place of an ISO date.